**Is prompt injection only a web-fetching problem?**

*My Claude API agent never browses. It reads support tickets and build logs through my own tools, so I assume injection doesn't apply to me.*

That assumption is wrong: any tool can be a channel for it. Who wrote the tool matters less than who can influence the text the tool returns. Tickets, emails, build logs and fetched pages can all hold content from sources you don't control.

An attacker able to shape that content might embed instructions meant to redirect Claude. This is called indirect prompt injection. In your setup, whoever files a ticket decides what its body says, and your ticket tool hands that body to Claude. Treat all tool output as untrusted, including output from tools you built yourself.